**Where do the Workforce Management endpoints in Anthropic's Zoom plugin for Claude come from? Did someone write that list by hand?**

They are generated. The Zoom plugin lives under `partner-built/zoom-plugin` in Anthropic's knowledge-work-plugins GitHub repository, and its rest-api skill includes a reference file, `workforce-management.md`, that acts as an endpoint inventory for the Zoom Workforce Management API. The file says its HTTP methods and paths are generated from the `paths` object of the official Zoom API Hub OpenAPI document, which it mirrors for this product area. That document is published here:

```
https://developers.zoom.us/api-hub/workforce-management/methods/endpoints.json
```

The file itself is at `skills/rest-api/references/workforce-management.md` inside the plugin directory.